A piano tuner's visits always need a label and two times. Only some involve extra people, and only some repeat monthly. The developer of her booking helper wants a model for expressing that mix in a Python function Claude can call.

Anthropic's calendar example for the tool runner (`client.beta.messages.tool_runner()`, beta namespace) fits. `@beta_tool` derives the schema from the signature: three `str` parameters, plus `attendees` and `recurrence` defaulting to `None`. The docstring holds a one-line description and an `Args:` entry per parameter, and the return value is a JSON string.

```python
@beta_tool
def create_calendar_event(
    title: str,
    start: str,
    end: str,
    attendees: list[str] | None = None,
    recurrence: dict | None = None,
) -> str:
    """Create a calendar event with attendees and optional recurrence.

    Args:
        title: Event title.
        start: Start time in ISO 8601 format.
        end: End time in ISO 8601 format.
        attendees: Email addresses to invite.
        recurrence: Dict with 'frequency' (daily, weekly, monthly) and 'count'.
    """
    if attendees and len(attendees) > 10:
        raise ValueError("Too many attendees (max 10)")
    return json.dumps({"event_id": "evt_123", "status": "created", "title": title})
```

It needs `import json` and `from anthropic import beta_tool`.